**Two projects landed on me at once: an in-app helper for shoppers and one for our store staff. Is there a starting point from Anthropic, and can I file support tickets against it?**

Start from Claude for commerce, Anthropic's open-source blueprint, which covers both halves: a shopping agent that customers use inside your app and a merchant agent for the people running the store. The repository at github.com/anthropics/commerce-agents holds the code, the setup instructions, and the safety documentation.

On the second question, plan to own the code. The blueprint is a reference implementation that you fork and adapt to your business. It isn't a supported product, and it isn't a hosted service.